**Anthropic's Business Associate Agreement (BAA)**

The Business Associate Agreement, or BAA, is the agreement Anthropic provides to cover its HIPAA-ready commercial services. Examples of those services are the first-party Anthropic API, Claude in Microsoft Foundry, and Enterprise plans. As part of the BAA, customers of these services are subject to certain configuration requirements. They also face limitations on which features and integrations are available to them.